**Q: Copy-pasting prompts for Claude into each fresh Slack channel is eating my Mondays. Every launch we do gets its own channel with its own rules. Can software take this over?**

It can, provided you're a Claude Enterprise organization. The Claude Tag API is in beta and isn't available to anyone else. Claude Tag is Claude working as a teammate in Slack, and the API is built for your situation: many project channels, each needing different instructions. Your own systems configure those channels and audit them afterward, which takes the hand work away from a person. A script that already runs at project kickoff, for example, could also store that channel's instructions for Claude.